Anthropic's May 2026 study of Claude Cowork sessions listed six categories after the top two. In order, they were software development at 8.7%, DevOps and infrastructure at 7%, research and intelligence at 6.4%, data analysis and business intelligence at 5.8%, document processing and extraction at 4.1%, and sales and revenue operations at 4%. Each figure is a share of sampled sessions.